**Q: Service account list from the Claude API: alphabetical, or what?**

It isn't alphabetical. `GET /v1/organizations/service_accounts`, the List Service Accounts endpoint in the Claude API's beta organization API, orders results by creation time, newest first. The most recently created service account leads the first page, and older accounts follow as you move through later pages with the `next_page` cursor.

The query parameters are `include_archived`, `limit` and `page`, and none of them changes the order. For a list sorted by `name`, or oldest first, collect the pages and sort them in your own code. The call needs an OAuth access token with the `org:admin` scope; Admin API keys don't work.